A fortune-cookie manufacturer generates messages with Claude Sonnet 4.6 and raises the randomness of the output so that slips don't repeat. Out of curiosity, the developer asks whether those messages are marked as machine-written.

Anthropic's text watermark is the relevant feature. As reported on November 3, 2026, text generated by Claude Sonnet 4.6, Claude Opus 4.7, and Claude Mythos 5 carried it on the platforms listed in the Help Center article "How Claude marks AI-generated content".

One exception was stated, for Claude Sonnet 4.6: text generated for a request that set `temperature`, `top_p`, or `top_k` to a non-default value might not carry the watermark. The fortune generator sets a non-default `temperature`, so its text could lack the mark. Leaving all three parameters at their defaults, on a listed platform, kept Claude Sonnet 4.6 requests outside that exception.